A game developer named Tomas updated Claude Code on Monday, and now every prompt he types is turned away. His script that calls `claude -p` is refused as well. His studio had recently set up cloud sign-in for Claude Code through its Enterprise Admin Console.

This is how in-app sign-in behaves. In-app sign-in means that Claude Code signs the developer in to the organization's cloud provider with Google, Workforce Identity or Entra ID sign-in. On a version that has it, Claude Code refuses each prompt, `claude -p` included, until the developer completes that sign-in. Tomas works in the terminal, so he runs `/login` inside Claude Code. His teammate who uses VS Code opens a terminal and runs this command instead:

```
claude auth login --organization-gateway
```